**Adding a stock check without leaving an older model**

A bookshop's recommendation chat has been tuned on `claude-sonnet-4-6` for months. The owner now wants it to check shelf stock through the shop's own function, and the developer fears this forces a move to a newer generation.

It doesn't. Tool definitions, passed in the `tools` parameter of a Claude API request, are a stable feature that supports these Claude 4-series models:

- `claude-opus-4-8`
- `claude-opus-4-7`
- `claude-opus-4-6`
- `claude-opus-4-5-20251101`
- `claude-sonnet-4-6`
- `claude-haiku-4-5-20251001`

`claude-mythos-preview` is supported as well. Two of the identifiers, `claude-opus-4-5-20251101` and `claude-haiku-4-5-20251001`, are listed with a date suffix and the others without one. The bookshop can keep its `model` value and add a tool with a `name`, a `description` and an `input_schema` to the request.